With two identifiers in hand, Python code can read the record of one Claude Tag Bundle's attachment to a Slack channel or workspace. The attachment's target ID goes first, the Bundle's ID goes in `bundle_id`, and the Python SDK method is `client.beta.organization.claude_tag.bundles.targets.retrieve`:

```python
client = anthropic.Anthropic()

target = client.beta.organization.claude_tag.bundles.targets.retrieve(
    "btgt_011CZkZpBv9yQd6wKhAr8MnU1CZkZwPd5fSj8tMxUr3ZcH",
    bundle_id="capp_011CZkZjLP1cWxj5EtMmdgbq",
)

print(target.type)
```

The last line prints the type of the returned Bundle target. Only Claude Enterprise organizations can use this beta Claude Tag API.